A podcast editing tool asks Claude for episode titles. When a request takes too long, the Python backend crashes with a traceback, and the developer has patched it with a catch-all `except Exception` that hides real bugs as well.

The Anthropic Python SDK for the Claude API raises a specific exception on timeout, `anthropic.APITimeoutError`, which can be caught alone:

```python
import anthropic

client = anthropic.Anthropic(timeout=20.0, max_retries=2)
try:
    response = client.messages.create(
        model="claude-opus-5-6",
        max_tokens=1024,
        messages=[{"role": "user", "content": "Suggest a title for an episode about tide pools."}],
    )
except anthropic.APITimeoutError:
    print("Title suggestions took too long.")
```

Timed-out requests are also retried according to `max_retries`, the setting for how many times the SDK tries again. Its default is 2, and the value 0 disables retrying. The tool therefore needs no retry loop of its own for slow requests.